Three months into his first job, a junior developer hesitates to keep interrupting the one experienced colleague on his team, yet he wants to understand why his changes get flagged. Anthropic's case study on CodeRabbit, a code review platform that uses Claude, addresses this gap. It says the platform provides senior developer-level insights that bridge knowledge gaps between junior and senior developers and make code reviews more educational and accessible. Aravind Putrevu, Developer Relations Lead at CodeRabbit, explained how: "Claude empowers developers by delivering insights into architectural patterns and code dependencies." He added, "Its contextual explanations accelerate developer learning while proactively identifying security vulnerabilities." By Putrevu's account, a review serves a newcomer in two ways at once, since it explains the code in context and points out security weaknesses.